**Dates ahead of the clock and clashing units**

A record stamped as created, last modified or transacted after the moment the consolidation ran casts doubt on its system's `as_of` value, and Claude for Manufacturing treats that value as untrusted. Due dates, promised dates and delivery dates are exempt from this check. Separately, when one key turns up with two different units, the plugin neither adds the values together nor converts one into the other. In the data-consolidate skill these two conditions, checked on every tab, are flagged `future_timestamp` and `units_conflict`.